`ANTHROPIC_PROFILE` names a stored profile for the Claude Platform `ant` CLI, but it can't displace a credential held in the environment. Whenever `ANTHROPIC_API_KEY` or `ANTHROPIC_AUTH_TOKEN` is set, that variable takes precedence over the profile named by `ANTHROPIC_PROFILE`, and over the active profile too. API requests are then sent with the environment credential. `ant` says so in a note printed on stderr, and `ant auth status` shows which credential source was selected.